Phase 3 (Validate) of Anthropic's On-Call Kit replays the incidents held out during mining, grades each replay and writes the results to `replay-results.md`. In the kit's fictional web-shop example, 8 held-out incidents were replayed with grades of 5 ✅, 2 ⚠️, 1 ❌ and 0 🚫, reported as an 87% pass. The single failed replay produced a proposed diff to the `card-declines.md` reference. The diff was applied and the gate passed.